A user who wants a contract or other document checked, redlined, or run through a review playbook has a dedicated option in the GC AI plugin for Claude. The review can take a single document or several, measures them against a GC AI playbook, and ends with a summary of what was found. In the plugin's marketplace listing, this component goes by the name review-document.